**Textbook passage: latency as a property of the verdict path**

With Inference hooks, which only Claude Enterprise organizations can use, Anthropic sends a *frame* (a signed request describing a prompt, tool calls or a file) to the organization's AI security server and receives an allow or deny verdict. Under enforcement this exchange lies on the user's path: the server's round trip is added to each governed request across the organization. Fast verdicts and a load test ahead of any large rollout follow directly from that.

Two optional checks create further waiting points, and neither is exempt in shadow mode. When **Validate tool calls** is on, a response that produces a tool call frame pauses for its verdict. When file checks are on, every checked upload pauses for its own.

Timeouts put a ceiling on these waits:

| Frame | Setting | Range | Default |
| --- | --- | --- | --- |
| Prompt, tool call | One verdict timeout set by the administrator | 1 to 10,000ms | 5,000ms |
| File | **File verdict timeout (ms)** | 1 to 10,000ms | 10,000ms |

A timeout is not a processing allowance. The prompt and tool call budget spans the whole exchange, which means connecting, completing the TLS handshake, sending the request and receiving the response. If those network steps together take 700ms of a 5,000ms budget, the scanner has 4,300ms left at most.

For files, transmitting the frame is charged to the file timeout. A quick scanner behind a slow link can therefore miss the deadline on a large frame, and since the default already equals the maximum, raising the setting beyond 10,000ms is not an option.